On his first week at a travel startup, Kwame is asked to try the team's protected Model Context Protocol (MCP) server. A colleague's old notes describe copying a code out of the browser's address bar and trading it for a token with a hand-written request.

The MCP Inspector does that work as part of its OAuth flow. Once it has identified itself to the authorization server, it opens the authorization URL in the browser, where Kwame signs in and consents. The authorization server then redirects to the Inspector's callback URL, carrying the authorization code. The Inspector exchanges the code for tokens, persists the tokens, and retries the original connect that the server had refused. Kwame's part in these steps is the sign-in and the consent; receiving the code, exchanging it and reconnecting are handled by the Inspector.